**Q: Each value passes alone, but this combination fails on Claude Opus 4.7 with API version `2023-06-01`. What am I missing?**

```json
{"temperature": 1, "top_p": 0.99}
```

The values are fine; having both fields is the problem. The Claude API returns a 400 error for any request that carries `temperature` and `top_p` together, even when both sit at their defaults. That rule covers Claude 4.7 and later models, Claude Mythos Preview, Opus 4.6, Sonnet 4.6, Opus 4.5 and Haiku 4.5. Delete one of the two.

`top_k` doesn't clash with either field. It can accompany `temperature` or `top_p` wherever it's accepted, which means Opus 4.6, Sonnet 4.6, Opus 4.5 or Haiku 4.5 without thinking on `2023-06-01`. Opus 4.7 doesn't take it.